**A gateway key that never reaches the login host**

Omar's company requires a custom header on requests to its internal hosts. He put it in the `headers` of a managed MCP server entry for Claude Desktop, and named an authorization server on a different host under `oauth`. After an app update, that host rejects sign-in requests.

Claude Desktop 18.35363.0 or later sends `headers` and `headersHelper` output only to the scheme, host and port of the entry's `url`. Naming another server in `oauth` doesn't extend that. When another origin answers `401` or `403`, `main.log` on the user's device names the headers that were left out, which is how Omar confirms the cause.

He has two fixes: move sign-in to the MCP server's own origin, or have the other origin accept sign-in requests without those headers.